Having followed Anthropic's instructions after a failed bucket check, an engineer at a bakery-supply wholesaler reruns her script seconds later. The script still reads the record ID that she saved in a config file on day one.

Two details matter here. She is activating an External Storage, Anthropic's record of her Google Cloud Storage bucket for customer-owned storage in Enterprise Frontier Safeguards (beta), and the first attempt returned `storage_verification_failed`.

The first is timing: if the fix involved applying the Terraform file again, she waits 10 minutes before resending the Admin API's activate request. The second is the target: if a `message` in `error.details.failed_checks` told her to create new External Storage, the new record is the one to activate. With the Python `client`, she passes the new ID:

```python
storage = client.beta.organization.external_storage.activate("estrg_...")
```

A `storage.status.type` of `available` shows that every check passed.